# Code review: agent upgrade to Claude Fable 5.2

The pull request upgrades a Python agent that runs on the Claude API, operates a desktop through computer use, and uses the advisor tool. Its only change replaces `"claude-fable-5-1"` in the model assignment, leaving this line:

```python
model = "claude-fable-5-2"
```

**Model ID: approved.** `claude-fable-5-2` is the correct replacement for `claude-fable-5-1`.

**Computer use: blocking.** The tool list still contains `computer_20251124`. Amazon Bedrock is the one platform where Claude Fable 5.2 doesn't return a 400 error for that tool, and this agent calls the Claude API. Please declare `computer_toolset_20260801`, the computer use toolset, and remove the old tool.

**Advisor: blocking.** In this setup the executor is the model running the task and the advisor is the model named in the advisor tool's `model` field. The executor is now Claude Fable 5.2, but the advisor was left on the earlier model. A Claude Fable 5.2 executor has to be paired with a Claude Fable 5.2 or Claude Mythos 5.2 advisor, so the field must be `claude-fable-5-2` or `claude-mythos-5-2`. Claude Mythos 5.2 is limited to organizations verified through Anthropic's verification programs, and ours isn't verified, so use `claude-fable-5-2`.

**Evals: requested before merge.** The description has no results for the new model. Rerun the eval suite and include a sweep over the effort parameter, which sets thinking depth. Make `high` the first data point, because that is the level Claude Fable 5.2 uses by default.